A data scientist wants Claude Code to reach a notebook tool, so she copies an install command from a teammate's old notes. Running `claude mcp add` returns:

```text
Cannot add MCP server: your organization's managed settings allow only MCP servers that plugins provide
```

This error appears when the setting `strictPluginOnlyCustomization` is `true` or its list includes `mcp`. Administrators use it for the "plugin servers only" pattern. With `mcp` in the list, users can't add MCP servers through `~/.claude.json` or `.mcp.json`, so editing those files by hand is no workaround. Skills-directory plugins stop loading as plugins, while servers from other plugins still load. For her, this means the tool has to arrive through a plugin, or her administrator has to change the managed setting.